Baseline context usage can drop sharply on Claude Platform if Claude finds its tools only when it needs them. Take an agent with 50 tool schemas: each is marked `defer_loading: true` so that it stays out of the context window at the start, and a tool search tool is included so that Claude can look tools up on demand. The lookup adds a small amount of latency, namely one extra turn. This arrangement is called tool search.